Naming a tool in `tool_choice` is rejected unless Claude is permitted to call that tool directly. A definition containing only the setting below opens the tool to programmatic tool calling, where Claude invokes it from code in the code execution container, but not to direct calls:

```json
{
  "allowed_callers": ["code_execution_20260120"]
}
```

Either include `"direct"` in that array, or drop the tool from `tool_choice` so that Claude reaches it from code. With neither change, the Claude API answers the request with HTTP status 400 and an `invalid_request_error`.